"Customized deployments" is the group of self-hosted Claude Managed Agents setups that add a step to every upgrade. The group has five members: a separate database role for migrations, the egress gateway on Kubernetes, your own sandbox image on Kubernetes, the Files API on Kubernetes, and agent identity on Docker Compose. The separate migration role applies to both platforms. Three of the others are specific to Kubernetes, and agent identity is the only one specific to Docker Compose.